Treating agents like coworkers, choosing between loops and dynamic workflows, and refusing to build for the model that exists today were the themes when Ramp CTO Rahul Sengottuvelu and Ramp Staff Software Engineer Austin Ray sat down with Claude Code's creator, Boris Cherny of Anthropic. Their conversation, "Building for the model that doesn't exist yet," belongs to a series where Cherny asks technical leaders about building with Claude Code, organization design and changing workflows. That series is called Office Hours with Boris Cherny.